**Q: I'm new to Zoom Phone and trying to map out the blocked list feature. What calls are available for it?**

The Phone API reference in the Zoom plugin for Claude (from Anthropic's knowledge-work-plugins repository) lists five operations under its Blocked List tag. Two act on the collection path: GET `/phone/blocked_list` lists blocked lists (`listBlockedList`), and POST `/phone/blocked_list` creates one. The operation ID for creation is `addAnumberToBlockedList`, although its summary reads "Create a blocked list".

The remaining three act on a single list at `/phone/blocked_list/{blockedListId}`. GET returns its details (`getABlockedList`), PATCH updates it (`updateBlockedList`), and DELETE removes it (`deleteABlockedList`). All paths sit under the base URL `https://api.zoom.us/v2`.